Microsoft Foundry (hosted on Anthropic) and Claude Models on Google Cloud (Google managed) each provide compaction and preserved thinking, the beta in which thinking in turns kept after an API-written summary can remain valid. Access is through the Messages API. Both platforms cover Claude Fable 5.2, Claude Mythos 5.2, Claude Fable 5.1, Claude Mythos 5.1, Claude Opus 5.6, Claude Opus 5.5, Claude Sonnet 5.6, Claude Sonnet 5.5 and Claude Haiku 5.5, which is exactly the set of nine available on the Claude API.